A farm co-op's ordering assistant has a Ruby web app and a Go background service, both calling Claude Sonnet 5.5 with adaptive thinking. Members should see what the assistant is doing while it checks harvest availability. The developer's notes say to set `display` to `"updates"` inside `thinking`, and she needs the right spelling for each codebase.

The Claude SDKs name the field by language. Ruby calls it `display_`, with a trailing underscore. Go and C# call it `Display`, and those two SDKs also write `Thinking` for `thinking` and `Tools` for `tools`.

Either service must also send the `thinking-display-updates-2026-08-18` beta in the `anthropic-beta` header. The progress-update `thinking` blocks then hold summaries of the model's notes, ready to render. Under `between_tools` thinking the field is omitted in every language, because sending it returns a 400 error.